**Switched thinking to `"between_tools"`, kept my `block_binding` config, and now I get a 400. Would another Claude model accept it?**

No model will. The Claude API treats both `"disabled"` and `"between_tools"` as thinking off, and sending `prefix_mismatch_behavior` with thinking off is a 400 error on every model.

The setting, `thinking.block_binding.prefix_mismatch_behavior`, comes with the beta header `thinking-binding-controls-2026-08-01`. It decides what happens to thinking blocks that fail the prefix check, which compares `system`, `tools`, and earlier messages with what came before each block. Remove it from requests where thinking is off. A combination that works on Claude Opus 5.6 is `"type": "adaptive"` alongside `"block_binding": {"prefix_mismatch_behavior": "drop_block"}` in the `thinking` object.